Slack conversations with Claude Tag at a robotics startup run on the company's own runner pool, so the developer of its activity archive looks for them among sessions from staff laptops and finds none. The Compliance API on Claude Platform, available for sessions to Claude Enterprise organizations only, splits sessions into two endpoint families. Local session endpoints (`/v1/compliance/apps/sessions/local`) return sessions that run on users' machines. Remote session endpoints (`/v1/compliance/apps/sessions/remote`) return sessions that run in the cloud in Anthropic-managed environments, and they also return Claude Tag sessions on a self-hosted runner pool and sessions in the new projects experience, wherever those run. The archive should query the remote family for its Claude Tag conversations and keep the local family for laptop work. Claude Tag coverage is in beta.